The Code Modernization Playbook, written by Anthropic, singles out financial gain as the most significant return that code modernization can bring. It explains that operational expenses fall in two ways: maintenance costs decrease, and the need for specialized expertise is reduced. According to the playbook, teams that embrace code modernization can then spend more of their resources innovating.